As a trade-off, turning off thinking on the Claude Messages API has a clear gain and a clear cost. Claude answers with no reasoning first, which saves time and tokens when the task is short and routine. On a task with several steps, quality drops. There is also a reach problem, because many models do not allow thinking to be turned off. Lower effort is the better thing to try first.